After working with Zoom's native SDK, an engineer joins a game studio and is asked to bring meetings into an Unreal title. He assumes that every call he remembers will act the same way in the engine, and he is puzzled to see method names he has never met.

His assumption is one that the Zoom plugin's Unreal Lifecycle Workflow document cautions against. The document, part of the plugin's Meeting SDK skill in Anthropic's `knowledge-work-plugins` GitHub repository, lists this wrapper-specific risk: "Some wrapper methods are modified or newly introduced vs native SDK method behavior." In Unreal, the Zoom Meeting SDK is used through a C++ wrapper or a Blueprint wrapper. Some of their methods have been changed relative to the native SDK, and some are new.

The warning applies to some methods, not all, so he should check a wrapper method's behavior instead of relying on what the native one does.